**Connecting a Colab notebook to Claude**

Before a notebook can send requests to Claude, it needs a Claude API key and a client object. For the Claude Cookbook's MongoDB RAG tutorial (March 2024), you obtain the key from the settings page on Anthropic's official website. The Python code looks it up under the name `ANTHROPIC_API_KEY` through `userdata`, the `google.colab` helper for values stored in Google Colab secrets. After `import anthropic`, the key is handed to the `anthropic.Client` class:

```python
import anthropic
client = anthropic.Client(api_key=userdata.get("ANTHROPIC_API_KEY"))
```